**"Claude Code: Focus last message" and arrow keys in VS Code**

"Claude Code: Focus last message" is a command added to the Claude Code VS Code extension in version 2.1.268 (September 10, 2026). It moved keyboard focus to the newest message in the conversation. The release also let the Left and Right arrow keys change where an always-allow permission rule is saved. Both additions were made for keyboard and screen reader users.